Most people on a paid Claude plan with code execution enabled can carry on a long chat and seldom run into length limit errors, which appear when a message exceeds the maximum input length allowed. The reason is that Claude steps in when context limits come near and condenses the earlier part of the conversation. This behavior is Claude's automatic summarization of earlier messages, and it makes such errors rare rather than impossible.